**Setting up a read-only plugin inventory tool: what do I put in the access request?**

*First time integrating with the Plugins API. I only need to list plugins and versions, and I'm unsure who approves this.*

Address the request to your Claude Enterprise organization's primary owner, who is the person that creates the scoped Admin API key these endpoints require. For a tool that only reads, ask for the `read:plugins` scope, which the `GET` endpoints accept. If you later upload, change, or delete anything, the `POST` and `DELETE` endpoints accept `write:plugins`. Some endpoints accept other scopes as well. Confirm eligibility first: the Plugins API is available only to Claude Enterprise organizations, not to Claude Platform (Claude Console) organizations or to organizations with HIPAA readiness enabled.